**Q: How does the initiating-coverage skill discount the forecast cash flows in its DCF?**

Task 3 (Valuation Analysis) of the initiating-coverage skill, part of the equity-research vertical plugin in Anthropic's financial-services GitHub repository, discounts each of five forecast years separately and adds the results. FCF is unlevered free cash flow, and WACC is the weighted average cost of capital:

```
PV of Projected FCF = Σ [FCFt / (1 + WACC)^t] for t = 1 to 5
```

In practice, each year's FCF is multiplied by its discount factor. The workflow's illustrative example uses a 10.8% WACC. The 2025 FCF of $250M times 0.9026 gives $226M, and the 2029 FCF of $500M times 0.5988 gives $299M. The five present values total $1,372M.